**Q: If the Claude Tag API answers `404` for my Bundle, may I conclude that the rest of my request passed validation?**

No. A well-formed request gets the Bundle `404` even if it has other errors, so those errors can be hiding behind it. Fix the Bundle ID, then be ready for further complaints.

A Claude Tag Bundle's ID starts with `capp_`. It is the `id` on the Bundle and fills `{bundle_id}` in paths. A valid ID returns `404` in two situations: the Bundle doesn't exist, or it belongs to another organization. Since each request acts on the key's organization, the second case can mean that you're using a key from a different one. The Claude Tag API is a beta for Claude Enterprise organizations only.